**`command.run` and `$.ui.open` in a Claude Code mod**

`command.run` is the event that a Claude Code mod handles to act when its command runs, and a filter such as `{ command: 'gallery' }` limits the handler to that one command. `$.ui.open` opens a pane, which is a sidebar beside the transcript in a wide fullscreen terminal and a framed region above the prompt otherwise. This JavaScript handler, attached inside the mod's exported `register(on)`, combines the two and returns an empty object:

```javascript
on('command.run', { command: 'gallery' }, async ($) => {
  await $.ui.open({ id: 'gallery', focus: true, closeOnEscape: true })
  return {}
})
```